Merging a whole page into one string before sending it to the Claude Messages API has a predictable effect on citations: every one of them repeats the entire page. Five citations of that page produce five copies of the full text, because a text block is the smallest unit that can be cited and the page has only one. This happens when the `content` array of a `search_result` block contains a single text block, and the full text shows up in the `cited_text` field of each `search_result_location` citation.